During a technical rehearsal, a theater's lighting assistant gains access to the fog machine only once the stage crew plugs in its controller, and loses it when they unplug. The first build rebuilt the tool list each time, which broke long sessions on Claude Haiku 5.5.

Claude Haiku 5.5 has preserved thinking: editing the `tools` array, other than for a deferred tool, invalidates the thinking already in the conversation, and the request can get a 400 error from the Claude API's prefix check.

The API lets `tools` stay fixed while the available tools change. When the controller appears, the app appends a `role: "system"` message containing a `tool_addition` block. When it disappears, the app appends one containing a `tool_removal` block. These requests carry the beta header for the case at hand. The same method covers an MCP server or plugin that connects mid-conversation.